A chess training program in Python should show two kinds of output while Claude analyzes a position: the summary of its reasoning and the advice itself. The developer needs a loop that tells them apart.

The stream object of the Claude Python SDK can be iterated event by event. Content arrives in events whose `type` is `content_block_delta`, and `event.delta.type` says which kind it is. A `thinking_delta` holds its text in `delta.thinking`, while a `text_delta` holds it in `delta.text`.

```python
import anthropic

client = anthropic.Anthropic()

with client.messages.stream(
    model="claude-opus-5-6",
    max_tokens=20000,
    thinking={"type": "adaptive", "display": "summarized"},
    messages=[{"role": "user", "content": "How should White meet the Sicilian?"}],
) as stream:
    for event in stream:
        if event.type == "content_block_delta":
            delta = event.delta
            match delta.type:
                case "thinking_delta":
                    print(delta.thinking, end="", flush=True)
                case "text_delta":
                    print(delta.text, end="", flush=True)
```

`display: "summarized"` matters here, because many models omit thinking text by default.